**One of our people is in several mapped directory groups in Claude for Government. I figure the most powerful mapping wins, so Owner beats User, right?**

That belief can cost an Owner their admin portal access. For roles, the deciding order is one you can neither see nor change, and **User** can win over **Owner**. Don't map a group that includes your Owners, such as an all-staff group, to **User**. You don't need to anyway, since once the organization has a role mapping, directory-linked members other than a Primary Owner get **User** when none of their groups is mapped.

Seat tiers work differently. When a provisioned user is in several groups mapped to tiers, the group ranked highest in your tenant's group priority sets the tier.